**What order does `listSessions()` return things in? Need the ten newest for a project.**

Newest first. The TypeScript Agent SDK's `listSessions()` sorts its results by `lastModified`, the session's last modified time, in descending order. The first item in the array is therefore the newest session, and you don't need to sort anything yourself. Combine the project directory with a `limit` of 10 to get that project's 10 most recent sessions:

```typescript
import { listSessions } from "@anthropic-ai/claude-agent-sdk";

const sessions = await listSessions({ dir: "/path/to/project", limit: 10 });

for (const session of sessions) {
  console.log(`${session.summary} (${session.sessionId})`);
}
```

This prints each session's display title followed by its ID. Dropping `dir` makes the same call search across all projects.